**Code review: the `evaluate` function for a Claude ticket classifier**

The Python function below comes from the Claude Cookbook guide "Classification with Claude" (May 19, 2024), lightly condensed. It runs a classifier on every test example concurrently for speed, then calculates accuracy metrics and a confusion matrix. `labels` is the list of category names, and `plot_confusion_matrix` draws the matrix.

```python
import concurrent.futures
from sklearn.metrics import classification_report, confusion_matrix

MAXIMUM_CONCURRENT_REQUESTS = 5

def evaluate(X, y, classifier, batch_size=MAXIMUM_CONCURRENT_REQUESTS):
    results = [None] * len(X)
    with concurrent.futures.ThreadPoolExecutor(max_workers=batch_size) as executor:
        future_to_index = {executor.submit(classifier, x): i for i, x in enumerate(X)}
        for future in concurrent.futures.as_completed(future_to_index):
            index = future_to_index[future]
            results[index] = future.result()

    y_true = [label.strip() for label in y]
    y_pred = [label.strip() for label in results]

    report = classification_report(y_true, y_pred, labels=labels, zero_division=1)
    cm = confusion_matrix(y_true, y_pred, labels=labels)
    print(report)
    plot_confusion_matrix(cm, labels)
```

**Ordering is handled correctly.** `as_completed` yields futures as they finish. The `future_to_index` map remembers each ticket's position, and the list sized in advance lets every result land in its own slot, lined up with `y`.

**Concurrency is bounded.** `batch_size` becomes `max_workers`, so it decides how many API requests are in flight at once. Its default is `MAXIMUM_CONCURRENT_REQUESTS`, a cap that exists because of rate limits.

**One inconsistency to flag.** The guide's prose describes that constant as 1 by default, but its code assigns 5. Check the rate limits documentation for your usage tier before choosing a value. A higher tier allows a larger number and a faster evaluation.

**Labels are normalized on both sides.** Calling `.strip()` on the true and the predicted labels removes surrounding whitespace before scikit-learn compares them. Both scoring calls receive `labels=labels`, and the report also receives `zero_division=1`.